"Wipe it and start clean" is the habit of a developer at a wedding-planning service, who is linking the vendor database to Claude. The Helm install stopped with a hook error, and her usual script removes the whole namespace before a retry.

For an MCP tunnel in Claude Enterprise, she should skip that script. After a failed Helm install, the `mcp-tunnel` Secret must stay, and so must its namespace. The Secret can hold a certificate authority (CA) that is already on the tunnel, even though the install as a whole failed.

The way forward leaves both in place. She reads the setup Job's log, corrects the error it shows, and follows the procedure for running setup again, which says when `helm uninstall` should be used.

```bash
kubectl -n mcp-tunnel logs job/mcp-tunnel-setup
```

An install with another install name uses that name in place of `mcp-tunnel`.